Two modules in Anthropic's re:Invent 2025 coding agent demo (riv2025-long-horizon-coding-agent-demo) depend on no other module in the project. `src/github_integration.py`, home of `GitHubIssueManager`, uses just PyGithub plus the standard library. `src/git_manager.py`, which supplies `GitManager` and `GitHubConfig`, uses just the standard library plus boto3. Both of them, together with `src/cloudwatch_metrics.py` and its `MetricsPublisher`, make up the internal dependencies of `bedrock_entrypoint.py`.